**The callback that never fires**

Choir directors using a rehearsal-planning app sometimes finish connecting Claude, press the browser's Back button, and reopen the same approval link. They send screenshots of an error page, while the app's callback logs show nothing at all.

This is expected behavior in Claude Platform OAuth, a Beta Service. The flow begins with a pushed authorization request (PAR), in which the back end sends the authorization parameters to `https://auth.claude.com/v1/oauth/par` and gets a `request_uri`. That value lasts 10 minutes and works once. If it has expired or was already used, `auth.claude.com` displays an error page itself and doesn't redirect the browser, so no `error` parameter ever reaches the app.

The fix is to start again with a new pushed authorization request. A "Try again" button in the app should send a fresh PAR and use the new `request_uri`.